`ant beta:sessions create` is the command in the preview `ant` CLI that creates a Managed Agents session. It takes an agent, an environment ID and a title, and with `--format json` it returns JSON that can be piped to `jq -r .id` to capture the session ID. Anthropic's "Agents that remember" workshop uses it this way:

```bash
SES_A=$(ant beta:sessions create --agent "$AGENT" --environment-id "$ENV" \
  --title "Write test (no memory)" --format json | jq -r .id)
```